**I'm setting up per-user config for the Claude Office add-in on Anthropic's Entra app. I assume step one is registering my own extension schema?**

No, there is no schema to create. Eight extension attributes are already registered on Anthropic's Entra app (`c2995f31-…`), so your only job is to write values. With Microsoft Graph, you write a property on the user whose name has this form:

```
extension_c2995f3111e74882b7a7ef9def0a0266_<key>
```

Here `<key>` is one of the eight registered config keys, such as `gcp_region`. The add-in reads the value back as the `extn.<key>` claim in that user's ID token. This depends on `entra_sso=1` being set in the add-in's manifest. The `/claude-for-msft-365-install:update-user-attrs` command in the `claude-for-msft-365-install` plugin covers this procedure.